**Zoom plugin: Meeting SDK environment variables**

The meeting-sdk skill belongs to the Zoom plugin, a Claude plugin for planning, building and debugging Zoom integrations that sits in the partner-built folder of Anthropic's knowledge-work-plugins GitHub repository. The skill's environment-variables reference names six standard `.env` keys for Zoom Meeting SDK apps:

```
ZOOM_SDK_KEY
ZOOM_SDK_SECRET
ZOOM_MEETING_NUMBER
ZOOM_MEETING_PASSWORD
ZOOM_ROLE
ZOOM_ZAK
```

For each key, the reference gives whether it is required, what it is used for and where its value is found.